One listing call covers cloud runs of Cowork scheduled tasks, including those a user set up through the unified Claude experience. That call is the remote session list in the Compliance API, open to Claude Enterprise organizations with a Compliance Access Key scoped `read:compliance_user_data`. The inclusion concerns Cowork tasks; most runs of Claude Code cloud scheduled tasks stay outside the list, apart from runs in a new projects experience project, which it can return.